After the opening small talk of each weekly dispatch call, a freight company's operations lead wants to bring all the AI help back with a single click. Tomasz, who maintains their Windows meeting client, expects to pass some option, because switching things off needed one.

Switching on needs no option. In the Zoom Meeting SDK for Windows, `TurnOnAllAICompanions()` on `IMeetingAICompanionController` takes no arguments, whereas `TurnOffAllAICompanions` takes a bool about deleting meeting assets. The example in the partner-built Zoom plugin, part of Anthropic's knowledge-work-plugins repository, guards the call with two checks: `IsTurnOnAllAICompanionsSupported()` for support, then `CanTurnOnAllAICompanions()`.

```cpp
IMeetingAICompanionController* aiCtrl = meetingService->GetMeetingAICompanionController();

if (aiCtrl->IsTurnOnAllAICompanionsSupported()) {
    if (aiCtrl->CanTurnOnAllAICompanions()) {
        aiCtrl->TurnOnAllAICompanions();
    }
}
```

The plugin lists host privileges as a prerequisite for starting AI Companion features.